**Giving Claude skills for YOLO work**

Someone who wants Claude's help selecting a YOLO model, annotating datasets, training, tuning, running inference, exporting and deploying can find agent skills for those stages in one Claude marketplace plugin. According to the listing, the skills work across the Ultralytics Platform web UI, the Python package, and the `yolo` and `ul` command-line tools. The plugin is named Ultralytics YOLO, and its page is claude.com/marketplace/plugins/ultralytics-yolo.